A long Claude API conversation may need a different effort level for its next question, and reprocessing the cached messages to get it is avoidable. A top-level `effort` change would invalidate the messages cache. An empty system message carrying the setting does not:

```json
"messages": [
  ...history,
  {"role": "system", "content": [], "output_config": {"effort": ...}}
]
```

Later turns use the new effort, although one inserted after a turn containing nothing but `tool_result` blocks takes effect only when a user turn with new input arrives. The feature is called per-message effort, and it needs the beta `mid-conversation-output-config-2026-07-01`.